"Add the second install" is the opening phase of a certificate option change on an MCP tunnel in Claude Enterprise. It has four steps, done in this order:

1. Stay within three tunnel clients (pods and hosts) across all installs.
2. Choose another install name and a new directory.
3. Check whether the first install should be removed early.
4. Set up the second install with the new certificate option.

The setup itself comes last, after capacity, naming and the early-removal check are settled.